**Any rule of thumb for estimating a Claude batch bill on the back of an envelope?**

Three facts cover most of it. First, the Message Batches API bills all usage at 50 percent of standard Claude API prices. Second, rates are quoted in dollars per MTok, meaning per one million tokens, so $5 / MTok is $5 for every million tokens. Third, for every model in the batch price table, the output rate is five times the input rate.

Claude Sonnet 5.6, for example, costs $1 / MTok for batch input and $5 / MTok for batch output. A job with 10 million input tokens and 2 million output tokens comes to $10 plus $10, or $20. The published batch rates already include the discount, so don't halve them again.